**Q: Roughly what would 4,000 web lookups through the Claude API run me, if a few hundred of them error out?**

On the Claude API, the web search tool is billed at $10 USD per 1,000 searches. Only searches that complete are charged, because a search that fails with an error is not billed. If 300 of your 4,000 attempts ended in errors, you would pay for 3,700 searches, or $37 USD.

The size of each result set has no effect on that fee. One search counts as one use whether it brings back a single page or many pages. Budget separately for tokens, since search-generated content is also charged at standard token costs on top of the per-search price.